A person who wants to build a modular pattern tile with Claude, working from explicit shapes, repetitions, a layout and a palette, can find a plugin for that purpose in the Claude plugin marketplace. The listing calls this work shape illustration and says the resulting tile is saved in the person's MegaScenes library. The plugin is named Image Generator, and its maker is MegaScenes.